**Design note: a retry stage for a Claude batch pipeline**

*Context.* The pipeline submits work through Claude batch processing, which executes a large set of Messages API requests asynchronously and hands back a single result per request. Some requests may be declined by a safety classifier. The design adds a stage that resends those requests to another model after the batch ends.

*Model coverage.* The pattern for retrying refused batch requests supports these models: `claude-fable-5-2`, `claude-mythos-5-2`, `claude-fable-5-1`, `claude-mythos-5-1`, `claude-fable-5`, `claude-mythos-5`, `claude-opus-5-6`, `claude-opus-5-5`, `claude-opus-5`, `claude-sonnet-5-6`, `claude-sonnet-5-5` and `claude-haiku-5-5`.

*Platform coverage.* Its status is stable on each of the following: the Claude API, Claude Platform on AWS, Amazon Bedrock, Amazon Bedrock (bedrock-runtime), Microsoft Foundry, and Claude Models on Google Cloud in both the Anthropic managed and Google managed forms.

*Two retry routes.* The stage can place refused requests in a second batch or send them as ordinary direct requests. The direct route is for runs with only a few refusals, and its benefit is that it skips the batch wait. The second batch handles the rest.

*Cost assumption.* The estimate for the retry stage includes cache writes. No fallback credit accompanies a batch refusal, because there is no credit token on it. If the refused request used a prompt cache, the retry is charged for writing that cache again.